Ingrid builds video games on her own and likes to approve each thing her coding assistant looks at. She works in Auto mode, the default in the Claude extension for VS Code, where Claude might check her recent terminal commands or open tabs without asking. She would prefer more control without switching modes.

Permission rules give her that, as the Claude changelog described on December 13, 2026. With them, she can have Claude ask for her approval before each lookup, and this holds in any mode. She can also turn access off: to her recent terminal commands, to her open tabs, or to both. Ingrid could, for instance, shut off access to open tabs and leave terminal commands available for build questions. The lookups themselves are absent from some setups, including third-party providers or those with telemetry turned off.